# Briefing: what a `forceHotReloadPrompt` yes is worth

**Subject.** `forceHotReloadPrompt` is a managed-settings option of `sec-default`, a mod built into Claude Code. It asks a person before mods in the session's dev-mods folder (`dev-mods/<session id>` under the config home) turn on.

**What the person sees.** Default, acceptEdits and plan modes produce two questions: the engine asks about the folder, then the plugin asks and names the organization. In bypass, and in auto while its classifier runs, only the plugin asks. The choices are `Turn them on`, which loads the folder's mods for that session, and `Not now`, which refuses them. The answer holds for the process, so edits that trigger reloads raise no new question.

**How far a yes reaches.** A yes is the only answer stored. It goes into the plugin's `$.store` under the folder, or into a file beside the plugins' stores on a cloud session's own machine. Whatever Claude later edits or adds in that folder loads without another question. Resuming keeps the session id and therefore the yes. Forking creates a new id and an uncovered folder.

**Known limits, as the `sec-default` README lists them.**

- The question travels through `$.ui.ask`, so a host, or a person's mod that is already loaded, can answer it.
- The yes lives in a file under the plugins directory. Anything running as the person can write that file, including Claude's Bash and Write tools in those modes.
- Mods are covered. What Claude can run through Bash in those modes is not.
- Only the session's dev-mods folder is watched. A mod written into a `--plugin-dir`, another hot-reload folder or the installed-plugins store with a registry entry prompts no question.
- If the `sec-default` module itself fails to load, it judges nothing and mods load unasked.